The Zoom plugin's `virtual-agent/web` skill sets an order for debugging a Zoom Virtual Agent web embed: policy checks come first and business logic comes second. Its hard guardrail reads, "Keep CSP and script host policy validated before debugging business logic." CSP stands for Content Security Policy. The skill is one part of the partner-built Zoom plugin for Claude in Anthropic's knowledge-work-plugins repository, and its description also lists CSP-safe deployment among the topics it covers.